**Why an auto-install marketplace acts as `"available"`**

If a plugin marketplace set to `"auto_install"` or `"required"` in Claude Desktop on 3P leaves installation up to users, check where it is hosted. On a public host such as `github.com`, a public git repository, a git entry without a credential, and any `url` marketplace all fall back to `"available"` behavior until their version is fixed. The exception is a set of four Anthropic marketplaces, provided the entry omits `ref`. The missing piece in the other cases is a pin: a full commit SHA in `ref` for git, or `manifestSha256` for `url`.